tiktok-ads-action-plan is an agent skill included in TikTok Ads Optimizer - Automations.app, a Claude marketplace plugin whose 11 skills are read-only. It starts from TikTok campaign findings that have been verified and produces two things from them: an optimization plan backed by evidence, and a review checklist. The plugin's listing on claude.com describes it in those terms.